One `save_note(filename, text)` helper handles every write in a wedding-planning app: the first draft of a couple's vendor list and each later change to it. The developer wants to back that helper with Claude Managed Agents memory stores (beta) and assumes a filename is all it needs.

The API identifies the target differently for the two kinds of write. CreateMemory makes a new text document, called a memory, at a `path`. UpdateMemory changes a memory that already exists and finds it by its `mem_...` ID, which goes in the URL:

```
POST /v1/memory_stores/{memory_store_id}/memories              (create, by path)
POST /v1/memory_stores/{memory_store_id}/memories/{memory_id}  (update, by ID)
```

So the helper splits in two. The first save supplies a `path`, and every edit supplies the ID. Repeating the create for an edit does not work, because an occupied path returns `409`. Both endpoints use the `agent-memory-2026-07-22` beta header.